Claude Code monitoring and Cowork's OpenTelemetry logging push data outward while activity happens. Each event's telemetry, with token, cost, and host metadata included, streams to a collector that your organization runs. Anthropic's Compliance API works the other way around. You request retained transcripts, organized per session, from Anthropic when you need them, and your existing Compliance Access Key authorizes the call. Its session endpoints serve Claude Enterprise data only.